"Only selected" is the Capability access setting that limits a Claude Enterprise custom role to the capabilities an admin has picked. A role with this setting includes those capabilities and no others. The two bulk settings, "All capabilities" and "All generally available," behave differently: a role set to either one picks up new capabilities automatically as they launch. A custom role is an admin-defined set of permissions assigned to groups, and it affects only members whose role is set to "Custom."